**When Anthropic publishes cache-read shares for "agent loops," what counts as one? Is it any long conversation?**

Not directly, because the Claude API has no conversation identifier, so conversation length can't be counted. For its prompt cache statistics covering the 14 days ending August 23, 2026, Anthropic used a stand-in applied to each organization-day, meaning one organization's usage on one day. All four conditions had to hold:

- The requests carried tool definitions and tool results.
- The prompts held 9 or more prior tool calls on average.
- Caching was used.
- The organization made at least 10 such requests.

That filter matched 303,003 organization-days across 106,487 organizations. A long chat with no tools wouldn't qualify, and neither would a tool-using agent with caching turned off.